**We have one org for customer traffic, where we offer EFS to our customers, and another for internal engineering. Which Access Transparency rules does the internal one follow?**

The internal organization follows the ordinary rules for its platform. When you offer Enterprise Frontier Safeguards (EFS, in beta) to your customers, different Access Transparency rules apply only in the organization that carries your customers' traffic. That holds on Claude Platform, Claude Platform on AWS, and Claude Models on Google Cloud (Anthropic managed).

Access Transparency records Anthropic personnel access to the data it covers, and it stays on permanently once enabled. To learn where it's already active, ask your Anthropic account team, which can tell you the organizations and workspaces that have it.